A workflow run that stays open after an interrupt is expected behavior in Claude Managed Agents (beta) sessions that use dynamic workflows. Pending tool calls on child threads outside the run get closed, while those on the run's own threads can't be counted on to close. Naming a run's thread as the target stops nothing. These are the limits of the `user.interrupt` event, which does not end runs.